**Q: Can you give concrete examples of what Gumroad's support staff built with Claude?**

Anthropic's case study on Gumroad, an e-commerce platform for digital creators, lists six feature developments led by the customer support team's new capabilities with Claude:

- Keyboard shortcuts for replying to tickets, which streamline response times.
- Sorting functionality based on creator earnings, which the case study says "will improve user experience."
- Removal of assigned tickets from the "all" queue, to make the workflow more efficient.
- Support ticket analytics, credited with providing valuable insights.
- Holistic updates to help documentation, for comprehensive user guidance.
- Improved purchase lookup, for quicker issue resolution.

Three of the six deal directly with support tickets: the shortcuts, the queue change, and the analytics.